**One of our groups shows `source_type: "scim"`. What does that mean for editing it?**

*I wanted to rename it and kick out two people. My key has every group scope. Claude Enterprise, if that matters.*

That value marks a group provisioned by your identity provider. The identity provider owns both the group's name and its member list, so the Admin API can change neither, even with the `write:rbac_groups` scope. Do the rename and both removals in the identity provider instead of calling `DELETE /v1/organizations/rbac_groups/{rbac_group_id}/members/{user_id}`.

Reading is still open to you: `GET /v1/organizations/rbac_groups/{rbac_group_id}/members` with `read:rbac_groups` lists who is in the group. If you automate group cleanup, check `source_type` first and route `scim` groups to whoever runs the identity provider.